**Fetching more rows per request**

A nightly script at a design agency makes many small requests to collect the company's Cowork and Claude Code sessions. Marek, who maintains it, notices that no response holds more than 100 rows, and he wonders whether he can ask for 1,000 at once.

The `limit` query parameter of `GET /v1/compliance/apps/sessions/local` in the Claude Compliance API sets the maximum number of results. Marek's script omits it, so the default of 100 applies. The minimum is 1 and the maximum is 500, which puts 1,000 out of range.

```bash
curl "https://api.anthropic.com/v1/compliance/apps/sessions/local?limit=500" \
    -H 'anthropic-version: 2026-10-21' \
    -H "Authorization: Bearer $ANTHROPIC_COMPLIANCE_API_KEY"
```

For sessions beyond those 500, the script sends the response's `next_page` cursor as the `page` parameter. A value of `limit=1` suits a quick look at the response shape.